Players of a fantasy game complain that every villager now sounds like the same wry innkeeper. The developer is puzzled, because the Claude prompt that writes the dialogue beat the previous version on most cases in her head-to-head eval.

The symptom is cross-case mode collapse: outputs for different inputs converge to one style. A per-case pairwise judge, which sees one input and two candidate outputs, structurally cannot detect it. Each line of dialogue can score "better than baseline" on its own while the whole set grows uniform, since the judge never looks across cases.

Where this is a risk for the app, the pairwise judge should be paired with a programmatic or set-level diversity metric, one that measures variety over the outputs instead of quality within a single comparison. For the game, the win rate stays, and a measure of how much the villagers' lines differ sits beside it.